**Hey, I want more people to find my server, so I was thinking of listing it in the official MCP Registry under five different names. Is that okay?**

No. The official MCP (Model Context Protocol) Registry prohibits submitting data with the intent to confuse or mislead others, and repeatedly posting the same or similar servers under different names is one of its named examples. The others are spam, off-topic marketing content, and posting a server in a way that falsely implies a third party is affiliated with it or endorses it. That list is not exhaustive.

A separate prohibition covers promoting or facilitating unlawful online gambling, or disruptive commercial messages or advertisements.